**Our Slack routine finished and Claude posted an "open the session" link. I clicked it and claude.ai said not found. Is the link broken? I'm the one who asked for the routine.**

Not necessarily. When Claude Tag (Claude in Slack) runs a session from a channel, that session belongs to Claude's own identity, not to whoever made the request. claude.ai therefore shows it only to accounts in the Claude organization paired with your Slack workspace, and among those only to people who could see the conversation in Slack. Everyone else gets a not-found page instead of a permission error. Check first that you're signed in to claude.ai with the account in the paired organization.